Every month, the cofounder of a résumé-feedback site wants usage figures for the whole company account. A developer writes a reporting job, runs it under the same identity as the production app, and gets HTTP 403, even though that identity sends messages all day.

The app runs on Claude Models on Google Cloud (Anthropic managed) with `roles/claude.user`, a Google Cloud IAM role that covers permissions on workspace resources. The report needs `usageAnalytics.list`, which is checked on the Anthropic organization. Among the three predefined roles, organization-level permissions belong to `roles/claude.admin` (Claude Admin), which holds everything in `roles/claude.user` plus permissions such as `externalKeys.*` and `usageAnalytics.list`.

The developer grants `roles/claude.admin` on the Google Cloud project to the identity that runs the report. That identity then also holds every Claude User permission, along with `externalKeys.*`. Some routes might not be available to a given organization.